An engineering manager is sorting through the workflows in the partner-built Zoom plugin for Claude and has to decide whether one of them fits her roadmap. Her company is about to release in-app Zoom meetings on several native clients.

The plugin's "Native Meeting SDK Multi-Platform Delivery" flow names three situations in which to use it. The first is shipping a shared meeting feature set across multiple native clients. The second is needing consistent auth/signature and role policy across platforms. The third is needing version-drift guardrails and staged rollout checks per platform.

She can hold her project up against each condition. Her apps share one feature list, her backend lead wants a single signing and role policy, and her release team wants checks platform by platform, so all three apply and the flow suits her work.